Triage of zero-scoring cases differs from the grading spot-check in coverage. In `/claude-api hillclimb`, which improves a Claude-powered app against a fixed eval, the spot-check samples a handful of the lowest-scoring baseline cases, while triage covers every case that scored zero. Each one is classed as a harness error or a grader verdict by reading the per-case error field or the errors sidecar, wherever the runner records failures. Harness-error cases are dropped from the scored denominator before round 1.